**Q: We've locked in our Claude model and effort setting and aren't revisiting them. What's left is how the prompt is phrased. Can anything test wordings for speed?**

That is the situation `/claude-api hillclimb` fits. Run it with the goal "Cut latency", and it tries different prompt wordings against your project's eval, the test that checks answer quality. It suits the stage you describe: model and effort settled, wording still open to tuning.

First work out where wording can shorten the wait in your code and where it can't. If you raise this with `/claude-api latency-optimize`, it answers that question for your code, then offers `hillclimb` once and carries on with it in the same session if you say yes. You do need a runnable eval before `hillclimb` can do its work.